The Federation Metadata XML is a file that an admin downloads from Microsoft Entra ID while configuring SAML single sign-on (SSO) for Claude. Once downloaded, it is uploaded in the WorkOS setup flow, the SSO flow started from Claude's Identity and access settings, at the point where the flow prompts for it. This upload is the last step of the SAML configuration, following Basic SAML Configuration and Attributes & Claims.